Raúl, a sales analyst, built a skill for working with data files, but the agent ignores it when he asks to chart last month's numbers from a spreadsheet. The line that tells the agent when to use the skill is three words long.

In Agent Skills that line is the `description` field in `SKILL.md` frontmatter, and it carries the whole burden of triggering. This before-and-after pair shows the rewrite that suits his case:

```yaml
# Before
description: Process CSV files.

# After
description: >
  Analyze CSV and tabular data files — compute summary statistics,
  add derived columns, generate charts, and clean messy data. Use this
  skill when the user has a CSV, TSV, or Excel file and wants to
  explore, transform, or visualize the data, even if they don't
  explicitly mention "CSV" or "analysis."
```

Raúl replaces his short line with the longer text and tries a few prompts to confirm that it triggers.